`{"type": "auto"}` is a value of `permission_policy` in Claude Managed Agents (beta `managed-agents-2026-04-01`). With it in place, a tool call may stop and wait until the developer approves or refuses it. If the run is unattended, the answer to such a pause should be `deny`. Replying `allow` to every paused call is never acceptable. On the `agent_toolset_20260401` entry, the policy is written as:

```json
"default_config": { "permission_policy": { "type": "auto" } }
```